**Which tools in Claude's Zip plugin fetch documents and transaction records?**

The Claude Marketplace listing for Zip, the procurement platform, names its tools individually, and several of them are lookups for documents and transactions. For agreements and billing records there are `get_agreement`, `get_invoice`, `get_credit_memo` and `get_change_order`. Receipts and payments are covered by `get_item_receipt`, `get_payout`, `get_cash_back` and `get_payment_terms`, while `get_product` concerns products. Two tools deal with attachments: `get_attachment` and `get_attachment_download_url`. The same tool list also holds lookups for company settings, such as `get_department` and `get_gl_account`.